Style Configuration, a part of the S&P Global tear-sheet skill in anthropics/financial-services, holds defaults that a firm can modify for its own brand. Common changes are swapping the color palette, changing the font (the skill notes that Calibri is standard at many banks) and updating the disclaimer text. The default primary color is navy #1F3864, used for the header banner background and section header text. The accent is #2E75B6, table header rows are #D6E4F0, alternating rows #F2F2F2, table borders #CCCCCC and banner text #FFFFFF.